A bookkeeper named Osei signed up for an AI Fluency course in Claude Academy and accepted the offer of a research conversation. He told a frank story about an error that he caught too late. Afterward he was curious whether the researchers had read that story alongside his half-finished lessons or his earlier chats with Claude.

The Anthropic Education Report "How people check Claude's work", published in September 2026, answers this directly. Interview responses were not linked to a participant's Claude Academy account, to course progress, or to Claude.ai conversation data. The report also states that no personally identifiable information appears in its analysis.

For Osei, this means the interview he gave through Anthropic Interviewer, the Claude-powered qualitative interviewer used for the study, was not matched with his lessons or his Claude.ai chats.